**I'm poking around the official Allotrope ASM schema repo for the first time. It looks like each technique gets its own folder, with a year and month underneath. Have I got the pattern right?**

Yes. According to the ASM schema overview in the instrument-data-to-allotrope skill of Anthropic's bio-research plugin, schemas for the Allotrope Simple Model (ASM) under `json-schemas/adm/` begin with a technique folder, continue with `REC/<year>/<month>/`, and end in a file named `<technique>.schema.json`:

```
json-schemas/adm/
├── cell-counting/
│   └── REC/2024/09/
│       └── cell-counting.schema.json
├── spectrophotometry/
│   └── REC/2024/06/
│       └── spectrophotometry.schema.json
├── plate-reader/
│   └── REC/2024/06/
│       └── plate-reader.schema.json
└── ...
```

The date segment differs by technique. Cell counting is listed at `cell-counting/REC/2024/09/cell-counting.schema.json`, while `spectrophotometry/REC/2024/06/spectrophotometry.schema.json` and `plate-reader/REC/2024/06/plate-reader.schema.json` both use 2024/06.